The sector-overview skill in Anthropic's anthropics/financial-services repository gives Claude instructions on data quality in its Important Notes. Claude is to source all market size data by citing the research firm or methodology. It is to distinguish between hype about the TAM (total addressable market) and the realistic addressable market. Because, in the skill's words, "Sector overviews age fast", Claude is also to note the date and flag data that may be stale.